A junior developer at a travel agency searches his notes on Zoom Contact Center for a name containing "Lifecycle" and gets no match, although he remembers copying something about the app's life cycle into them.

Spelling is the cause. His notes came from the iOS reference map in the partner-built Zoom plugin for Claude, in Anthropic's knowledge-work-plugins repository. The map lists three delegate protocols for the Zoom Contact Center iOS SDK, a separate group from the SDK's service protocols:

- `ZoomCCServiceDelegate`
- `ZoomCCChatServiceDelegate`
- `ZoomCCAppLifecyleDelegate`

The third name is spelled "Lifecyle" in the map, without the second "c" of the English word "lifecycle". A search for `ZoomCCAppLifecyleDelegate`, or just "Lifecyle", finds the entry. To confirm the spelling before typing it into code, he can check the SDK headers packaged in the iOS SDK zip, which the map names as a primary reference.